When a user supplies a product photographed from two angles, each photo should reach the model as a separate reference, and neither should be replaced by a prose description. This is possible because the image-edit model `nano-banana-2` and the video model Seedance 2.0 R2V each take more than one `--reference-image` flag. The rule to pass every relevant photo this way, and to point at references in prompts with the labels `@Image1`, `@Audio1` and `@Video1`, comes from the `quickdesign` skill for Claude.